A legal-research tool moves from Claude Haiku 4.5 to Claude Opus 5.6. The old code attached a special header so the model would reason between its case-law searches, and the developer wonders what to carry over.

Nothing needs carrying. Reasoning between tool calls is called interleaved thinking in the Claude API, and it is automatic under adaptive thinking, the mode where Claude determines when and how much to think. Claude Opus 5.6 always uses adaptive thinking. The old header, `interleaved-thinking-2025-05-14`, is a beta header meant for manual extended thinking, the legacy mode that sets a token budget.

In the Python SDK, a regular call is enough, with `search_tool` as the tool definition:

```python
response = client.messages.create(
    model="claude-opus-5-6",
    max_tokens=16000,
    thinking={"type": "adaptive"},
    tools=[search_tool],
    messages=[{"role": "user", "content": "Find rulings on easement disputes."}],
)
```